**`url_sources` on the `web_fetch` config**

`url_sources` is a read-only attribute of the `web_fetch` tool config in the `anthropic_beta_agent` data source, which belongs to the Anthropic Terraform provider (public beta) and retrieves a Claude Managed Agents agent. It says which sources contribute URLs that the tool may fetch, and its value is always in the object form. When it has not been set, it is null, and a null value allows every source.

```
tools.agent_toolset_20260401.configs.web_fetch.url_sources
```